**Which failed IP allowlist writes leave the list untouched, and which ones are ambiguous?**

When Claude's Admin API refuses a write to the IP allowlist (beta endpoints), nothing is saved. The uncertain cases are a timeout, an automatic retry and a 503, which means the list couldn't be read or saved, or the save couldn't be confirmed. In those cases an earlier attempt might have been stored. Wait a few seconds and read the list before trying again, as here in the Python SDK:

```python
import anthropic

client = anthropic.Anthropic()
allowlist = client.beta.organization.ip_allowlist.retrieve()
print(allowlist.ip_ranges, allowlist.ip_ranges_version)
```

Repeating a write that was already saved changes nothing, provided nothing else changed the list in between.